**Reviewing a teammate's PR: `assert len(entries) == 0` on Claude's `input_transformations`. Approve?**

Ask for a narrower assertion. The test is meant to catch prefix check failures, where your code alters content that sits before a thinking block. Only entries with reason `prefix_binding_mismatch` signal that. A demand for an empty array also fails after a model switch, because `model_binding_mismatch` or `organization_binding_mismatch` entries are expected then. In Python, with `response` from `client.beta.messages.create`:

```python
entries = response.input_transformations or []
assert not [e for e in entries
            if e.type in ("thinking_dropped", "thinking_mismatch_allowed")
            and e.reason == "prefix_binding_mismatch"]
```

Make sure each request passes `betas=["thinking-binding-controls-2026-08-01"]`, since the array comes with that beta header, and that the session contains thinking blocks on a model with preserved thinking.